**Some of our Macs opened the Claude Science desktop app in a browser tab and others in a separate window. What decided that?**

Ownership of the installed app decides it. On a Mac, an update that a member installs from inside Claude Science can move it from a browser tab to its own window, but only when that member's account owns the installed app and is able to replace it. A copy installed as root by device management therefore never switches. After the owning account makes the switch, every account that opens the same copy gets the own-window form. The standalone app has closed, with access ending on December 16, 2026 (January 8, 2027 for Enterprise), and Claude Science is now in Claude.